**Live output plus a token count for my logs, from one Rust request?**

*My CLI should show Claude's words while they're generated, and I also log output tokens per call. Can someone paste a complete snippet?*

One request covers both in the Anthropic Rust SDK (currently in beta):

```rust
let mut stream = client.messages().create_stream(params).accumulate().await?;
while let Some(event) = stream.try_next().await? {
    if let Some(text) = event.text_delta() {
        print!("{text}");
    }
}
let message = stream.final_message().await?;
println!("\n{} output tokens", message.usage.output_tokens);
```

The first line opens the stream, and `accumulate()` tells it to build the message too. The loop pulls each event with `try_next()` and prints whenever `text_delta()` has text, which gives the live display. After the loop, `final_message()` yields the complete message, and your log value is `message.usage.output_tokens`.